**Why does `/login` say "Contact your IT administrator"?**

*I set `forceLoginMethod` to `gateway` in managed settings and figured developers would pick our Claude apps gateway from the login menu. They hit "Contact your IT administrator" instead.*

The URL is missing. In managed settings, `forceLoginMethod` alone, without `forceLoginGatewayUrl`, leaves the developer at that message. Choosing the gateway by hand isn't possible either, because the login picker in the Claude Code terminal has no gateway option. Supply both login keys in the managed settings file:

```json
{
  "forceLoginMethod": "gateway",
  "forceLoginGatewayUrl": "https://claude-gateway.internal.example.com",
  "parentSettingsBehavior": "merge"
}
```

With both login keys present, `/login` opens on the **Cloud gateway** screen with the address filled in, and the developer presses Enter. The third key lets Claude Desktop pass the gateway's egress allowlist to the Claude Code sessions it launches.